After learning that `${VAR:?}` makes the shell fail on an empty variable, Lucía adds it throughout her cleanup script. Claude Code still flags this line:

```bash
D=$(pwd); rm -rf "${D:?}"
```

Claude Code protects critical paths, such as the root, home, and working directories, from `rm` and `rmdir`. It also counts a variable that the same command assigns from a directory-printing substitution like `$(pwd)` or `$(git rev-parse --show-toplevel)`, since the value can name the working directory or repository root. A `"${D:?}"` guard doesn't clear that check, because the variable isn't empty. Lucía should rewrite the removal with a literal path.

A literal path is also the fix when the flagged `rm` has a glob or trailing slash under a variable that is normally set, such as `$HOME`.